**Q: How does ai-governance-legal handle escalation for a legal aid clinic or a government office?**

The two share one practice-setting option, "Government / legal aid / clinic," but the follow-up questions differ. The cold-start-interview skill, which sets up the ai-governance-legal plugin in Anthropic's claude-for-legal repository, routes legal aid and clinic users toward a supervision-model framing in Part 4 of the interview. Those users are asked who supervises and when a matter goes up to the supervising attorney. For government users, the skill tells Claude to adapt and ask who inside the agency or office owns approval above the attorney's authority.